**Making a crowded toolbar readable to Claude**

Downscaling a full screenshot can turn a packed toolbar or tiny label into a blur. Claude API computer use solves this with an action that asks for one rectangle, given as top-left and bottom-right corners in `region: [x0, y0, x1, y1]`, captured at full resolution and fitted inside your normal screenshot dimensions without distorting its aspect ratio. That action is `zoom` in `computer_toolset_20260801`, and it is on by default like the other members. An environment unable to deliver such images should switch it off in the toolset's per-member settings instead of failing each call:

```json
{ "type": "computer_toolset_20260801", "configs": { "zoom": { "enabled": false } } }
```